**The eight endpoint-mapped tools of the Managed Agents TypeScript MCP server**

The TypeScript MCP server quickstart for Claude Managed Agents (`managed-agents/mcp-server-typescript` in anthropics/claude-quickstarts) has eight tools that each map onto a Managed Agents endpoint:

- `list_agents` and `get_agent`: `GET /v1/agents[/{id}]`
- `create_session`: `POST /v1/sessions`
- `send_message` and `interrupt`: `POST /v1/sessions/{id}/events`
- `get_session`: `GET /v1/sessions/{id}`
- `list_events`: `GET /v1/sessions/{id}/events`
- `archive_session`: `POST /v1/sessions/{id}/archive`

Two of the tools, `send_message` and `interrupt`, share the same endpoint and method, and `list_events` reads from that same path with `GET`.